**Finding the model ID of an agent version on Amazon Bedrock**

The model ID of a Managed Agents (beta) agent version sits one level down in the JSON that the Claude API returns on Amazon Bedrock. In the example response, the string `us.anthropic.claude-sonnet-5-5` is the `id` inside the `model` object:

```json
{"id": "us.anthropic.claude-sonnet-5-5"}
```

Two other fields of that example version, `resource_arn` and `archived_at`, appear as null. The response belongs to the List Agent Versions endpoint, `GET /anthropic/v1/agents/{agent_id}/versions`.